**Q: My upload to a Claude API beta endpoint was slow and ended in a timeout error about the request body. I'm guessing none of the request was carried out. True?**

True. The error code `request_body_timeout` means the request body did not finish arriving in time, so nothing was done. The Claude API beta reference offers two remedies: send a smaller body, or send it over a faster connection.

If you are sorting errors by status, note that this timeout is reported with HTTP status 400. Its details object is `BetaRequestBodyTimeoutErrorDetails`, which looks like this:

```json
{ "error_code": "request_body_timeout" }
```